A role whose blanket access is limited to stable product features holds a narrower grant than `capability_access_all`, the mode covering all product-feature entitlements apart from `inference_hooks_inspection`. Which entitlements belong to the stable subset is taken as it stands when the permission is checked. The action with this behavior is `capability_access_all_ga`, and it shares one limit with the wider mode: model-access entitlements are not part of it. It appears on `organization` grants in the Claude API's List RBAC Role Permissions response, a beta endpoint for Claude Enterprise organizations only.